Datasets from several technologies can be integrated in one call by passing a dictionary that maps each system name to its AnnData object. The call returns the integrated AnnData together with the trained model:

```python
adatas = {
    "10x_v3": sc.read_h5ad("10x_v3_data.h5ad"),
    "Smart-seq2": sc.read_h5ad("smartseq_data.h5ad"),
    "Drop-seq": sc.read_h5ad("dropseq_data.h5ad")
}

adata_integrated, model = integrate_cross_system(adatas)
```

Unless overridden, it uses `system_key="system"`, `batch_key="batch"`, `cell_type_key="cell_type"`, `n_top_genes=4000` and `n_latent=30`. The function, `integrate_cross_system`, is defined in the sysVI reference of the scvi-tools skill in the bio-research plugin of `anthropics/knowledge-work-plugins`.